**Recognizing a work object in a Claude API response**

A response with `"type": "work"`, an identifier like `work_...` in `id` and an identifier like `env_...` in `environment_id` describes a unit of work in a self-hosted environment. The first identifier names the work item itself, while the second tells which environment owns it. The `type` value never varies. This shape is the `BetaSelfHostedWork` object, and it is what the beta Acknowledge Work endpoint of the Claude API sends back.